**Q: Setting up a CI pipeline that calls the Claude API. I was going to log in with the CLI there, the way I do on my dev machine. Good plan?**

Use a different method for the pipeline. Signing in with the `ant` CLI (`ant auth login`, which opens a browser) is the recommended approach for local development. When code runs in CI, or on a server that has an identity provider, set up Workload Identity Federation instead. In practice your two environments authenticate differently: keep the CLI sign-in on your development machine and configure Workload Identity Federation for the CI job. The Claude API supports other authentication methods as well, API keys among them.